A Claude Enterprise user starting a new chat, a Cowork task, or a Claude Code session may be asked to pick a code before sending the first message, and the same prompt appears when creating a routine. In the terminal and VS Code this needs Claude Code 2.1.345 or later. Existing chats and projects show no such prompt. It comes from a tag whose Chats and sessions setting is "Required"; an organization may have up to five, each limited to "Predefined values only."